An agent waiting on a long MCP call in Claude Managed Agents (beta, async tools) has no view of how far along the work is, whether or not the MCP server publishes progress. Client code sees the familiar MCP tool call events, with `agent.mcp_tool_result` arriving once the call is over. This describes an MCP Task, a call that may run longer than the usual limit for an MCP tool.